For a long time, a sports news site has produced match recaps by writing the first few tags of Claude's answer in the `Assistant` turn and letting Claude finish. The team now plans to move to a model from Claude 4.6 onward and wonders whether this habit can come along.

It cannot. The technique is called prefilling, and it is not supported on Claude 4.6 and later models or on Claude Mythos Preview. Two replacements exist:

- **Structured outputs**, on models that support it. This is the feature to use for JSON that follows a schema.
- **System prompt instructions** that state the required format.

The site's recaps are XML, so a system prompt instruction is a natural fit:

```text
Reply with the recap only, with no introduction. Structure it like this:
<recap>
    <score>0-0</score>
    <headline>One sentence.</headline>
</recap>
```

If the recaps were JSON with a schema, structured outputs would apply, unless more flexibility were needed.